**Q: We turned off the Skills switch in our Claude Enterprise organization a while back and never touched anything labeled plugins. Am I right that the old setting is why synced plugins are now blocked in Claude Desktop?**

Yes, the earlier setting counts. The switch now named "Plugins and skills" is the same one that used to be called "Skills". Since November 30, 2026, Claude Enterprise organizations with that switch off have synced plugins blocked in Cowork and in the Code tab in Claude Desktop, as they already were in chat. Anthropic's changelog entry of December 7, 2026 states that this covers organizations that turned Skills off earlier, under the previous name.